`blockReadsOutsideWorkingDirectories` affects shell commands as well as Claude's file tools when the sandbox from `allowedWorkspaceFolders` or `allowedEgressHosts` is running in a Claude Desktop Code session. It hides the user's home directory and similar places, such as other users' home folders and mounted volumes. A sandboxed command can't read a hidden location even once the user approves it. An allowed root equal to or containing the home directory, like `~` or `/Users`, keeps home readable, so administrators list folders below it. The key requires Claude Desktop 1.46388.1+ and Claude Code v2.1.257+.